# Runbook: switching a self-hosted Claude Managed Agents server to API-only use

**When to use this.** All work on the server comes from applications and scripts, and the team has decided it no longer wants the browser console. That console is a webpage which a self-hosted Claude Managed Agents server serves at its API address. It is on by default, so it stays available until someone disables it.

**Before the change**

1. Ask who relies on the browser. The console lets people create agents, run sessions, and manage environments, credential vaults, memory stores, and skills with no SDK or CLI. Afterward, they do the same work from code or with the `ant` CLI, calling the server's API.
2. Let an administrator take any last look in the browser at work made with the server API key. Agents and sessions created with that key, the quickstart's among them, appear only to administrators. The key itself is no way into the console, which accepts only identity provider sign-in through **Continue with SSO**.

**The change**

1. Open the settings file and look for a `console` section.
2. If one exists, put `serve: false` inside it. If there is none, add the section:

```yaml
console:
  serve: false
```

3. Restart your servers. Editing the file is only half of the procedure, and the restart completes it.

**Expected result.** The server stops serving the console webpage. Agents and sessions are not stopped by this setting, and they keep working through the API.

**What to tell application owners.** Their calls to the server, for example at `https://cma.example.com`, still reach agents and sessions after the restart. The setting removes the browser interface only.